# Decision record: who changes the schema, and who checks the answer

**Setting.** Our event platform has a TypeScript web backend and a Go worker. Both call Claude Opus 5.6 (`claude-opus-5-6`) with structured outputs, which make the response follow a JSON schema. The schemas are plain JSON maintained by the data team.

**What the SDKs do**

- In the TypeScript SDK, `jsonSchemaOutputFormat()` passes a plain JSON schema to `parse()` with no Zod installation, and the API's response conforms to the schema.
- That helper transforms the schema unless told otherwise, and its transformation matches that of `zodOutputFormat()`. A second argument of `{ transform: false }` sends the schema as written.
- The helper runs no validation on the response, whereas `zodOutputFormat()` does. A broken constraint that the API doesn't support, `minimum` being one, passes unnoticed.
- In the Go SDK, transforming a map schema is something we request by passing it through `BetaJSONSchemaOutputFormat()`, on the beta API.

**Decisions**

1. The data team prepares each schema so it can be sent as is: `additionalProperties` is `false` on every object, and unsupported features, which return a 400 error, are removed.
2. The web backend turns transformation off, so the request carries the reviewed schema.

```typescript
output_config: {
  format: jsonSchemaOutputFormat(ticketSchema, { transform: false })
}
```

3. The Go worker puts its map directly in `anthropic.JSONOutputFormatParam`. If it ever needs SDK transformation, it moves that call to the beta API and uses `BetaJSONSchemaOutputFormat()`.
4. The rule that an order holds at least one ticket is enforced in application code after the response arrives.

**Revisit if** the backend adopts Zod, since `zodOutputFormat()` would add response validation in TypeScript.